A business with no costs and a perfect margin is what a skill will report if it reads `totalExpenses`, `grossProfit` or `grossProfitMargin` straight from the QuickBooks profit-and-loss summary. That summary disagrees with the report's rows: it gives `totalExpenses: 0`, `summaryBreakdown.expenses: 0` and `grossProfitMargin: 100`, with `grossProfit` matching total income. The fault is otherwise hidden, because `netIncome` is derived from the real expenses and comes out right. Anthropic's Small Business plugin documents this as Trap 2 in `quickbooks-report-traps.md`.